Once a tunnel is running, Claude needs an agent that knows which tunnel, subdomain and path to call. For the MCP tunnels quickstart on Claude Platform (research preview), **Subdomain** is `echo` and **Path** is `mcp`, entered after clicking **MCP server** under **MCP servers** and picking the tunnel. The agent itself is made with **Create new agent** in the **Agent** dropdown and given a name. An environment is chosen before the final **Create session** click. The flow begins with **Create session** on the Claude Console's Sessions page, `platform.claude.com/sessions`.